An engineering manager at a logistics company on the Team plan hears a complaint: one developer asked for the deep cloud review and got an ordinary review inside his own session instead. The manager wants a checklist for the whole group.

On Team and Enterprise plans, ultrareview, the Claude Code research preview that runs a fleet of bug-finding agents in a cloud sandbox, has three extra requirements:

- Claude Code v2.1.321 or later
- access to cloud sessions
- usage credits turned on for the organization

The developer's symptom matches what an outdated install does. On a version earlier than v2.1.321, `/code-review ultra` runs a local review in the session instead of the cloud one. The manager has him move to v2.1.321 or later, confirms that he has access to cloud sessions, and checks that the organization's usage credits are on.